A member of a Model Context Protocol (MCP) Working Group has a topic that will not be ready for the March 2027 specification release. She wants to mark in her calendar when priorities for the later releases start being planned.

SEP-3398, the MCP process proposal on release cycles accepted 2026-10-14, gives those starting points. Planning for the September 2027 release begins in late January 2027. For the March 2028 release, planning begins in late July 2027. Both fit the general rule that a cycle begins eight calendar months before its target release date. Cycles after those follow the full recurring calendar, in which releases generally fall on the last Tuesday of March and September and release managers confirm the exact date in each cycle's published calendar.